Suppose an engineering lead asks which Claude models account for last month's spending. In the legacy Usage and Cost API for Claude Console organizations, the answer comes from cost rows that include parsed fields like `model` and `inference_geo`, and those fields are returned once costs are grouped by description. If the question is instead which workspace spent the money, the costs are grouped by workspace. Both breakdowns are requested from `/v1/organizations/cost_report`, with `group_by[]=description` for the former and `group_by[]=workspace_id` for the latter.